**Why thorough tagging still leaves unassigned cost**

Complete tagging by a member doesn't remove all unassigned cost: part of it can still come through with no tag value. Code that maps report rows to departments has a second case to plan for, a value that isn't among the tag's own values, recognizable by its `anthropic:unknown` prefix. Both cases arise in Usage and Cost Analytics API reports with chat and session tags, in beta for eligible Claude Enterprise organizations.